**Testing a machine-creation command on one computer first**

Before rolling out a Claude Desktop item such as **Create Dev box** to a team, an administrator can check it on a single computer. The place for that trial is the personal settings file: `%USERPROFILE%\.claude\settings.json` on Windows and `~/.claude/settings.json` on macOS and Linux. The key to add is `sshHostCommands`, shown here in its macOS and Linux form:

```json
{"sshHostCommands": [{"id": "devbox", "name": "Dev box", "command": "acme-dev create", "startDirectory": "~/project"}]}
```

Swap `acme-dev create` for the real tool. With this value of `startDirectory`, Desktop selects `~/project` on every machine the command produces.